**Pull request review: removing a lock-handling step from a Claude Tag deploy job**

The pull request adds these stages to a deploy job that calls the Claude Tag API, which is in beta and offered only to Claude Enterprise organizations:

```text
1. Check whether Claude Tag read-only mode is on
2. If it is on, switch it off so the deploy can write
3. Apply the Terraform configuration
4. Switch read-only mode back on
```

**Comment on stages 1, 2 and 4.** These stages can't be built. The Claude Tag API has no endpoint that reports the state of read-only mode and none that changes it. Checking it, enabling it and disabling it are all done by an organization owner in claude.ai, so an automated job has nothing to call.

**Comment on stage 2.** The stage also rests on a misreading of the setting's name. In claude.ai it is labeled **API / Terraform read-only mode**, which sounds as if Terraform loses write access. The restriction actually falls on people who make manual changes in claude.ai and Slack. Neither the API nor Terraform is limited by it.

**Comment on stage 3.** This stage is fine on its own. Each Claude Tag API endpoint gives the same response with the mode on as with the mode off, so the job needs no branch, retry or special error handling for it.

**Requested changes.** Delete stages 1, 2 and 4. If the team wants the mode enabled, ask an organization owner to open Claude Tag's **Slack** page in claude.ai, go to the **Advanced** tab (https://claude.ai/admin-settings/claude-tag/channels/slack?scopeTab=advanced), and turn on **API / Terraform read-only mode** there.